**Where are the spreadsheets and slide decks that Claude made?**

*So one of our people had Claude build a spreadsheet in a claude.ai chat, and I pulled that chat with the Compliance API and looked at the user's attachments, and it isn't there. Where should I look?*

Check `generated_files` on the assistant's messages. In the Get chat messages response for a Claude Enterprise chat, that array holds files the assistant created during the conversation through tool use, such as PDFs, spreadsheets or slide decks. It typically appears on assistant messages and can be `null`. An entry looks like this:

```json
"generated_files": [
  {
    "id": "claude_gen_file_01TbR8wAcCeFhJkLnPqStUvX",
    "filename": "requirements_summary.csv",
    "mime_type": "text/csv",
    "size_bytes": 2048,
    "md5": "89968669461d95416549937168269d6b"
  }
]
```